`[Pasted text #N]` is the placeholder that Claude Code agent view (research preview) shows in its dispatch input, the prompt field at the bottom of the `claude agents` screen, after a large paste. It appears when the pasted text is longer than 800 characters or runs to more than three lines, and it keeps the input on one line. Nothing is cut: the full text is sent when you dispatch the session. To review or edit the collapsed text first, paste the same text again, and the placeholder expands back into the input.